**Advisor tool nudge: message placement**

The nudge for Claude Platform's advisor tool (beta) is a reminder for the executor model to consult its stronger advisor model. Append it as its own user message after the tool results, not as a sibling block in the same message; this keeps it clearly distinct from tool output. Consecutive user messages are valid, and in Anthropic's testing on Claude Haiku 4.5 and Sonnet executors they behaved equivalently to a sibling block. In Python, with `results` holding `tool_result` blocks and `NUDGE_TEXT` the reminder:

```python
messages.append({"role": "user", "content": results})
messages.append({"role": "user", "content": NUDGE_TEXT})
```